# `customHeadersHelper` with a Claude apps gateway

`customHeadersHelper` is a Claude Code settings key whose value is a script that prints an extra request header. It serves deployments where a proxy stands in front of a Claude apps gateway, the self-hosted service between Claude Code clients and the model provider, and that proxy requires a short-lived token in an additional header. Claude Code runs the script again to refresh the token. The key requires Claude Code v2.1.341 or later on the developer machine.